# Worked example: moving managed Macs to the Enterprise Admin Console

An IT team runs Claude Desktop on third-party (3P) on Macs through a mobile device management (MDM) profile. The profile carries the full configuration, including provider settings, so it holds keys other than app-behavior keys. It has no key that restricts the deployment mode. The team wants to edit settings in a browser, which the Enterprise Admin Console allows with no MDM profile or bootstrap server required.

**Building the configuration.** The team recreates its settings in the console on claude.ai. One group, the analysts, needs a few values that differ from everyone else's. A permission policy is the console's way to set the settings that differ for one group of users, so the team creates one for the analysts.

**What the Macs do in the meantime.** Nothing changes yet. Because the profile contains keys beyond app-behavior keys, each Mac keeps using the profile's configuration until its user moves it to the console's configuration by signing in.

**Checking versions.** The move by sign-in requires Claude Desktop 2.37337.0 or later. The team finds several Macs on an earlier version and updates them before asking those users to sign in.

**Auditing for gaps.** Once a Mac has moved, Claude Desktop reads just a few keys from the profile that remains installed, and this is true even for settings that the console leaves unset. The team compares the profile with the console key by key and enters each missing setting that the console can set before announcing the move.